**Q: I have rough scenario notes for my agent-sdk-workshop breakout. What should the finished README actually contain?**

A README for a breakout (a use-case agent in Anthropic's agent-sdk-workshop repository) has six parts:

- A one-paragraph description of what the agent does.
- **The scenario**: what's in the mock data and what the setup is.
- **How to run**: the command, such as `./workshop breakout my-agent`.
- **What to tinker with**: specific things to try, like adding a sub-agent or tweaking the prompt.
- **Good test prompts**: 3-5 prompts that exercise different parts of the scenario.
- **The edge case to watch**: the judgment test, contrasting what a lazy agent does with what a well-prompted one does.

The customer-support and account-intelligence breakouts' READMEs show the expected voice and depth.